On a deployment run record in Claude Managed Agents (beta header `managed-agents-2026-04-01`), `agent_archived_error` signals an archived subagent. The first trigger of the scheduled deployment (a cron-driven agent job) after the archiving records this failed run and pauses the deployment. The repair has three ordered steps:

1. Update the agent, removing or replacing the subagent.
2. Update the deployment with the same agent ID in `agent`, which moves it to the agent's latest version. A deployment otherwise keeps its version.
3. Unpause with `client.beta.deployments.unpause(id)`.